Broad questions such as "give me the big picture" or "how's my business doing?" are the intended triggers for a skill that combines several Intuit QuickBooks app reports into a business health briefing. That skill is called business-health-check. The Claude marketplace lists it as part of "[Retiring] Intuit QuickBooks", a retiring connector due to leave the directory on Dec 22, 2026.